**Runbook: rechecking latency settings when moving to another Claude model**

Several latency settings on the Claude API behave differently from one Claude model to the next. Run these steps whenever the target model changes.

1. **Confirm that the thinking setting is accepted.** If the code turns thinking off, or turns off only up-front thinking, verify support on the new model at the effort level the code sends. Acceptance varies with both: some models allow it at some effort levels, and others reject it.

2. **Look for per-message effort.** An application that raises or lowers effort between conversation turns needs a further check, since the thinking-off settings may not combine with per-message effort.

3. **Repeat the timing run with output tokens recorded.** With thinking disabled, some Claude models carry their reasoning into the visible reply. A result from the old model does not show whether the new one does this.

4. **Sort the limits into stops and signals.** A stop, such as a task timeout, is applied by the application's code or the API, and the model never sees it. A signal, such as an elapsed-time clock or a last-call message (a notice that the next call is the final one), is shown to the model for pacing and has no enforcement behind it.

5. **Review each signal against the new model's migration guidance.** Signals are harness text, meaning text added by the application code around the model. Some Claude models regard harness text found inside a tool result, or directly after one, as a possible prompt injection. Read the guidance for the target model before sending any signal.

6. **Run the eval** on the full configuration before release.